Cheaper usually suggests less accurate, but one Claude Platform cost lever raised accuracy. On a data task of 25 questions, Anthropic's correct answers rose from 7 to all 25, responses came faster, and cost fell by 92%. That saving was recorded with prompt caching turned off, so it describes an uncached comparison. The change responsible was handing Claude the data files through code execution.